To flatten monthly patterns as well as weekly ones in a noisy metric, a 28-day moving average does the job; for daily data whose pattern repeats by the week, 7 days is a good window. In Python the shorter version looks like this:

```python
df['ma_7d'] = df['metric'].rolling(window=7, min_periods=1).mean()
```

Setting `window=28` and storing the result in `df['ma_28d']` gives the longer version. Both are the noise-smoothing examples offered by the statistical-analysis skill in the Data Analyst plugin of Anthropic's knowledge-work-plugins repository.